**`batch/upsert` and the other HubSpot batch bodies**

`POST /crm/v3/objects/{type}/batch/upsert` is a create-or-update call in the HubSpot CRM API, keyed on a unique property. Each of its inputs carries `idProperty`, `id` and `properties`. The four sibling batch endpoints use different bodies, shown here as the hubspot-api skill reference in Anthropic's claude-tag-plugins repository writes them, with `?` marking an optional field.

```
batch/upsert   {inputs:[{idProperty, id, properties}]}
batch/read     {inputs:[{id}], properties, propertiesWithHistory?, idProperty?}
batch/create   {inputs:[{properties, associations?}]}
batch/update   {inputs:[{id, properties, idProperty?}]}
batch/archive  {inputs:[{id}]}
```